**Q: I ran a student's essay through a detector and no Claude mark came up. So a human wrote it, right?**

No, that result doesn't establish human authorship. Claude marks content in two ways: an imperceptible watermark embedded in generated text, and Content Credentials (C2PA), which are signed provenance metadata attached to files. Finding neither one doesn't show that the content wasn't AI-generated or AI-processed.

Claude's output can lack a detectable mark for several reasons. The text may have been heavily edited or be too short to give a reliable signal, a file's metadata may have been stripped, or that type of marking may not have been supported on the platform, feature, or file type used. The content may also come from a model before marking was supported for it.